**Q: Validate External Key, Claude API. Possible status values? Is there a separate one for timeouts?**

There are two values, and a timeout doesn't get its own. The `status` field returned by `POST /v1/organizations/external_keys/{external_key_id}/validate` is one of these:

- `"success"`: the encrypt/decrypt roundtrip that Anthropic performed against the configured KMS (key management service) key succeeded.
- `"failure"`: the roundtrip either failed or timed out.

Because an outright failure and a timeout both report `"failure"`, read the `error` field for the details. It holds the error message when the status is `"failure"` and is null otherwise. Anthropic waits up to 30 seconds for the roundtrip result.